# Deciding who may share a screen: host controls in the Zoom Video SDK for Web

According to the screen-share guide in the partner-built Zoom plugin for Claude, a host has two methods for controlling screen sharing, `setSharePrivilege` and `lockShare`. Both are host-only and are called on `stream`, the media stream obtained from `client.getMediaStream()`. The share privilege is the setting that says who may share, and `stream.getSharePrivilege()` reads its current value.

**If anyone may share,** set `SharePrivilege.Unlocked`, or call `lockShare(false)`.

**If only the host may share,** set `SharePrivilege.Locked`, or call `lockShare(true)`.

**If one person at a time may share,** set `SharePrivilege.OneParticipant`. The boolean passed to `lockShare` covers only the host-only and anyone cases, so this third arrangement comes from `setSharePrivilege`.

```javascript
import { SharePrivilege } from '@zoom/videosdk';

const privilege = stream.getSharePrivilege();

await stream.setSharePrivilege(SharePrivilege.Unlocked);     // Anyone can share
await stream.setSharePrivilege(SharePrivilege.Locked);       // Only host can share
await stream.setSharePrivilege(SharePrivilege.OneParticipant); // One at a time

await stream.lockShare(true);  // Only host can share
await stream.lockShare(false); // Anyone can share
```

Two client events let an application react to these decisions. When the host changes share settings, `share-privilege-change` fires with the payload `{ privilege }`. When the local user is forced to stop sharing, which the host can cause, `passively-stop-share` fires and carries a value of the `PassiveStopShareReason` enum.

The guide advises checking `getSharePrivilege()` and `isShareLocked()` before attempting to share, and handling `passively-stop-share` for shares that are already running.